**Q: My request is fine for the main Claude model, but adding a `fallbacks` list made it fail right away. I assumed backup models only get checked once they're needed?**

They're checked up front. With a list in server-side fallback (beta, Claude API), the API validates your request against all named models before the first model runs. Once each attempt's settings resolve, the request has to be one that you could send directly to that model. A problem with a backup therefore surfaces even when no refusal would have happened.

Passing validation doesn't guarantee a retry, though. The API may accept a schema that it can't enforce on a particular fallback model. In that case it runs no attempt on that model or on any entry after it, and you get the refusal back.